Kwame has reached the decision exercise in the Claude Academy course AI Fluency for Scientists (beta) and is unsure what to bring. He considers inventing a toy example, or listing all nine journals he has ever thought about for his manuscript.

The exercise asks for a real decision from his work that he faces now, with two to four options. Suitable examples include which instrument to buy, which method to use, or which journal to submit to. Kwame narrows his journal list to three. One condition applies: the decision must be one that his sharing rules, the limits he set on what data he is comfortable giving an AI, allow him to discuss. With that settled, he goes to his course chat and asks Claude to build a decision model, a table of weighted criteria with a score for each option.